**Gating merges on review severity**

A platform engineer who wants merges to depend on what Claude finds in review has a machine-readable input available: the tally of severity counts published by the check run. Without such a gate, the findings neither approve a pull request nor block it, and a code owner's approval remains mandatory under branch protection. This division between automated findings and human sign-off comes from the PR review play in Anthropic's AI-native SDLC playbook of August 21, 2026.